**Signing in to Vertex AI with a corporate identity in Claude Desktop**

Organizations whose users authenticate with a third-party IdP such as Entra ID, Okta or Ping can skip Google identities in Claude Desktop on 3P. Users sign in with your IdP, and a GCP STS exchange follows. Supplying the workforce-pool provider audience in `inferenceVertexWorkforceAudience` (version 1.10628.0 and later) switches sign-in to this Workforce Identity path for Google Cloud's Agent Platform. STS billing and quota fall on the Vertex project ID unless you name another GCP project in `inferenceVertexWorkforceUserProject`.